**The Analytics API key to use for tag reports**

A child organization's Analytics API key is the key that can group or filter usage and cost by tag in a setup with a parent organization. A parent organization's key reports across its child organizations, but each organization has its own tags. A parent-key request that groups or filters by project tag (`claude_project`) or by chat and session tag (`claude_apps`) returns a `400` error. Send one request per child organization instead. The rule belongs to Claude Platform's Usage and Cost Analytics API, in beta for these reports with the header `analytics-usage-cost-2026-08-24`.